**`is_coordinated` in List projects**

`is_coordinated` is a boolean on each project returned by the Compliance API's `GET /v1/compliance/apps/projects`. True means the project's conversations are remote sessions, and false means they are chats. A true value fixes the behavior of three other fields: `is_private` is always true, `deleted_at` is always null, and `updated_at` moves only when the project's own record changes. A message in one of the project's sessions leaves `updated_at` where it was.